**Where's the signup page for the Enterprise Admin Console?**

Access starts with a request to your Anthropic representative. Ask for the Enterprise Admin Console, the browser-based tool that manages a Claude Desktop 3P configuration hosted by Anthropic, and name the person who will be the Primary Owner. Anthropic then creates a Claude Enterprise organization for your deployment and emails that person an invitation. Whoever carries on with the setup needs the Owner or Primary Owner role in the new organization. If your company already has a Claude organization, or you also want a test organization, first look into sharing single sign-on between organizations, because that affects whom you name as Primary Owner.